A university library's developer suspects a break-in on the host that runs the catalog's MCP tunnel in Claude Enterprise. She asks the Owner to open the tunnel's page so they can begin shutting it down. He reports that he sees a **Beta** badge and can't find any **Connect tokens** section.

Those details change the order of work. The response for a research preview tunnel comes first whenever the tunnel's page has any one of these signs:

* A **Beta** badge
* A **Beta token**
* No **Connect tokens** section

The library's page shows two of them, so the pair begins with the research preview steps ahead of the standard compromise response, in which an Owner archives the tunnel and the engineer saves logs. If the research preview steps have already sent them to the standard response, they skip this detour and proceed.